**Q: Did Anthropic's DevRel team write the code of conduct for claude-code-playground from scratch?**

No. The `CODE_OF_CONDUCT.md` file in the GitHub repository anthropics/claude-code-playground is titled "Contributor Covenant Code of Conduct", and its attribution says it is adapted from the Contributor Covenant, version 2.1. One part has a second influence: the Community Impact Guidelines, which are the levels that community leaders follow when deciding consequences for a violation, were inspired by Mozilla's code of conduct enforcement ladder. The repository itself is a collection of Claude Code setups, skills and demos maintained by the Anthropic DevRel team, and its README states that it is not an official Anthropic product.